The owner of a small bakery needs someone to redesign her menu boards, and she already talks through most of her business planning with Claude. She wonders whether she can reach a pool of independent workers from the same conversation instead of starting over in another place.

The Upwork plugin is built for this. It is listed in the Claude marketplace on claude.com, at `https://claude.com/marketplace/plugins/upwork`, under the tagline "Post jobs, hire talent, or find work." According to the listing, the plugin connects Claude directly to Upwork, and the page carries an "Add to Claude" link that opens in a new tab. The first two parts of the tagline, posting jobs and hiring talent, describe what the bakery owner wants to do. The third part, finding work, speaks to the designer who might answer her posting.